Every request to a Claude Enterprise MCP tunnel fails, yet the tunnel's only certificate authority (CA) was uploaded with no error. One cause that produces this pattern is an intermediate CA. The upload accepts it, but it misses the type requirement, which calls for a private, self-signed root. The failures occur when no other CA is on the tunnel.